**We made a Claude Platform on AWS workspace in `us-west-2`, and I assumed workspaces were global. Can I call it through another region's endpoint?**

No. Each workspace on Claude Platform on AWS belongs to exactly one AWS region, and that region is the one whose endpoint you called when you created it. Yours was created in `us-west-2`, so the `us-west-2` endpoint is the only way to reach it. To work through a different region, create a workspace by calling that region's endpoint.

The workspace is also the unit that usage, quotas, cost, files, batches, and Skills roll up to. Since every workspace sits in one region, the Claude Console ends up giving you per-region breakdowns. The region binding does not pin where model inference runs; `inference_geo` or a workspace default controls that.